A prompt that tells a Claude Managed Agents (beta) agent to open `/data.csv` points at the wrong place, even when the session's `file` resource was attached with `mount_path: "/data.csv"`. Mounted input files live beneath `/mnt/session/uploads/`, so that file is really at `/mnt/session/uploads/data.csv`. The prefix is placed in front of whatever `mount_path` holds, and prompts should therefore refer to inputs by their full `/mnt/session/uploads/...` path.